**Building a workflow from tools and resources in MCP**

A complete task often needs both information and actions. Planning a trip, for instance, draws on read-only data such as a calendar (a resource) and on operations such as searching flights (a tool). In the Model Context Protocol (MCP), a server author can write a template that references the available resources and tools and so lays out a comprehensive workflow. The server feature that holds such templates is prompts, and a prompt written this way is described as context-aware.